**Code review: moving a PHP upload helper off the Files API beta**

The pull request updates a helper that stores generated reports through the Claude Files API with the Anthropic PHP SDK. The old version sent the `files-api-2025-04-14` beta header. The revised code reads:

```php
use Anthropic\Core\FileParam;

$file = $client->files->upload(
    file: FileParam::fromString($content, 'report.txt', contentType: 'text/plain'),
);
echo $file->expiresAt?->format(DATE_ATOM), "\n";
```

**Header removal: approved.** The Files API is no longer in beta, so `$client->files` is the right entry point and `files-api-2025-04-14` can go.

**Dependency version: change requested.** Header-free use of `$client->files` works only from SDK 0.43.0 onward. Please raise the project's minimum version to match.

**`fromString()`: approved.** The report already sits in `$content`, and `FileParam::fromString()` is the constructor meant for in-memory data. It passes along the contents, the name `report.txt` and the `text/plain` content type together.

**Nullsafe operator: keep it.** `expiresAt` is the time at which a file expires, and it is `null` for a file that has no expiry. This upload sets no `expiresInSeconds`, so `?->` skips the `format()` call and the line prints only a newline.

**Note on the expiry field.** Dropping the header also affects this field. A request that still sends `files-api-2025-04-14` receives the expiry back only when one is set. That is a further reason to use `$client->files` with no beta header wherever the helper reads `expiresAt`.